A web developer at a tutoring company keeps hearing that lessons over Zoom stutter for some students. She wants to test a student's connection from her own JavaScript code and needs to know which package to import and which object to create first.

A worked starting point is in the Zoom plugin, a Claude plugin for planning, building and debugging Zoom integrations. It lives under `partner-built/zoom-plugin` in Anthropic's knowledge-work-plugins repository on GitHub. Its probe-sdk skill includes an example called the Comprehensive Network Diagnostic Pattern, which runs a network diagnostic with the Zoom Probe SDK. The example opens with two lines:

```javascript
import { Prober } from "@zoom/probesdk";

const prober = new Prober();
```

The package is `@zoom/probesdk`, and the class is `Prober`. She needs this `prober` object first because the example's functions for starting and stopping a diagnostic both call methods on it.